`onActiveSpeakerEvent` is a client callback in Zoom's `@zoom/rtms` SDK that fires when the active speaker changes and passes `timestamp`, `userId` and `userName`. The partner-built Zoom plugin's RTMS SDK quickstart (anthropics/knowledge-work-plugins) names it as the solution when audio metadata is missing the userId: with a mixed audio stream (`dataOpt` 1 in the audio parameters), the app should use this event for speaker identification.

```javascript
client.onActiveSpeakerEvent((timestamp, userId, userName) => {
  console.log(`Active speaker: ${userName}`);
});
```